**Removing tool parameters too**

A tool interaction has two halves: the call, with the parameters Claude passed, and the result that came back. The Claude API's `clear_tool_uses_20250919` strategy, from beta context editing, touches only the second half unless told otherwise, so the call parameters remain in context. A developer who wants both halves gone can opt in to that. The setting for it is `clear_tool_inputs`, given the value `true`.